**A running tunnel you can't edit isn't a starting point**

Edit access to the tunnel's configuration matters as much as having the tunnel up. Whether it was set up with Helm or with Docker Compose, it should also route to the MCP server already. Line up someone with the Owner or Primary Owner role, since adding the connector takes one of them, and get the authorization server's metadata, usually found at `/.well-known/oauth-authorization-server` or `/.well-known/openid-configuration`. Together these are the prerequisites for OAuth sign-in through an MCP tunnel in Claude Enterprise.